**Recommended `max_tokens` for the advisor tool: 2048**

For the advisor tool (`advisor_20260301`, beta on the Claude Messages API), `max_tokens` on the tool definition caps advisor output per call, and the recommended starting point is 2048. Anthropic measured these results on a hard reasoning benchmark with n = 40 per configuration:

| `max_tokens` | Mean advisor output tokens | Calls truncated |
| --- | --- | --- |
| unset | ~4,200 to 5,900 | n/a |
| 2048 | ~630 to 840 | ~0% |
| 1024 | ~370 to 480 | ~10% |

A cap of 2048 reduced output roughly 7x with no detectable quality degradation. The minimum, 1024, reduced it roughly 10x.